Inference hooks can inspect a share of an organization's requests and uploads rather than all of them, expressed as a number between 0 and 100, where 0 turns inspection off. The share in force after a configuration change is visible in the Claude Compliance API: list activities with `GET /v1/compliance/activities` and read `rollout_percentage` on the `inference_hooks_config_updated` activity. An update that left the share as it was reports null, which should not be read as 0.